An HR business partner is following plans to hire in Germany and in a second country, each with its own tracked project. He wants to refresh the German project and wonders what exactly to type.

In the employment-legal plugin from Anthropic's claude-for-legal repository, the `expansion-update` skill brings an international expansion tracker (the file recording a country project's items and their status) up to date. It takes a country name as its argument, in the form `/employment-legal:expansion-update [country name]`. For his German project, the command is:

```
/employment-legal:expansion-update Germany
```

He may also leave the country out:

```
/employment-legal:expansion-update
```

Run that way, the skill asks which country is meant if multiple trackers exist. Since he has two, he would get that question, and naming Germany in the command skips it.